**Q: First plugin here. My MCP server binary ships inside the plugin folder. How should I point to it in the config? Can I paste the full path from my machine?**

Use the `${CLAUDE_PLUGIN_ROOT}` variable instead. The plugin-dev plugin's mcp-integration skill recommends it for portable paths in a Claude Code plugin's Model Context Protocol (MCP) configuration, and its workflow says to use it for all file references. Hardcoding absolute paths is on the skill's list of things not to do. In its `.mcp.json` example, both the server executable and the config file are referenced through the variable:

```json
{
  "database-tools": {
    "command": "${CLAUDE_PLUGIN_ROOT}/servers/db-server",
    "args": ["--config", "${CLAUDE_PLUGIN_ROOT}/config.json"],
    "env": {
      "DB_URL": "${DB_URL}"
    }
  }
}
```